A developer starting a new MCP tunnel integration today meets two paths with similar names and has to choose between them. The one to build on is `/v1/tunnels` on the Claude API. The other, with `organizations` in its path, is the Admin API's Get Tunnel endpoint, `GET /v1/organizations/tunnels/{tunnel_id}`, which `/v1/tunnels` supersedes. Get Tunnel is deprecated and disappears after a migration window ends.